**Q: So I opened a Gusto payroll to edit it and there's nobody in it. The employee list is just empty. How do I get people in there, and can I then change hours for my salaried manager?**

The connector notes in Anthropic's small-business plugin call this a payroll with no materialized roster: `employee_compensations` is empty and `calculated_at` is null. It takes two `update_payroll` calls. The first passes an empty `employee_compensations` array, which populates the roster, and the second carries the real changes.

For the manager, hourly lines are not the route. Those can be edited only for nonexempt FLSA statuses. A salaried person's adjustment goes in `fixed_compensations`, under a name that already exists.